Character counts are how a crossword-construction helper guesses that its chat with Claude has become too big, and the guess drifts from the true size.

The Claude API reports better numbers in each response's `usage`, and they suit on-demand compaction (beta, header `compact-2026-09-04`), where the application picks the moment to summarize. Adding input and output tokens estimates the next request, since the reply is sent back as part of it. In Python:

```python
conversation_tokens = response.usage.input_tokens + response.usage.output_tokens
if conversation_tokens > COMPACT_AT_TOKENS and turn < len(QUESTIONS):
    ...  # send the compaction request
```

The second condition skips compaction when no turn is left. Anthropic's sample loop sets `COMPACT_AT_TOKENS = 2000`, intentionally low so that a short demo compacts; production code should set it close to its real input budget. With prompt caching, `input_tokens` covers only tokens after the last cache breakpoint, so add `cache_read_input_tokens` and `cache_creation_input_tokens` too.